**Briefing: Anthropic's guide "Using LLMs to secure source code"**

*What it is.* On May 27, 2026, Anthropic published a guide with best practices for working with Claude Opus to build a threat model, discover vulnerabilities in a codebase, and then verify, triage and patch them. An accompanying repo includes skills for interactive workflows and a demo harness for autonomous scanning.

*Main conclusion.* Anthropic had been working with security teams to find and fix vulnerabilities in their own code and in open source software. Its primary takeaway was that discovery is now straightforward to parallelize, and that the bottleneck has shifted to verification, triage and patching.

*Evidence offered.* As an indication of that discrepancy, Anthropic pointed to its own scanning of open source software. As of May 22, 2026, it had disclosed 1,596 vulnerabilities, and to its knowledge 97 of them had been patched.

*The method.* Anthropic distilled the practices of the teams that found and fixed the most vulnerabilities into a six-step "find-and-fix loop":

1. **Threat model:** decide what counts as a vulnerability before scanning starts.
2. **Sandbox:** build an environment that isolates agents and proves exploits.
3. **Discovery:** have models look for vulnerabilities in the source code.
4. **Verification:** independently confirm which findings are actually exploitable.
5. **Triage:** deduplicate findings, assign severity and prioritize what needs fixing.
6. **Patching:** apply the fix, confirm the vulnerability is nullified and search for variants.

Steps four through six are the ones Anthropic identified as the bottleneck.